Lucia automates access setup for a research lab. Her script enables workload identity federation rules for workspaces, and she wants to know ahead of time which of the lab's rules it can handle and which might require a person in the browser.

The answer depends on each rule's `oauth_scope` value. With an OAuth token, the Claude API's Add Federation Rule Workspace endpoint (`POST /v1/organizations/federation_rules/{federation_rule_id}/workspaces`) can manage rules whose `oauth_scope` is `workspace:developer` or `workspace:inference`. For rules with any other scope, a Console session may be needed. Two scopes are in play and should not be confused: the token that makes the call must have `org:admin`, while `oauth_scope` is a property of the rule being enabled. Lucia can script rules with the two supported values and plan on the Console for the rest.